How fast a Claude usage limit runs down depends on two settings. Picking a model fixes the price of each unit of usage, which is generally higher for more capable models. Setting the effort level changes how many units a task consumes, so raising it brings more thoroughness along with longer waits and a quicker drain on the limit. The units are tokens, small pieces of text, and they measure everything Claude does: reading a prompt, handling files, thinking and writing its reply.